How much faster can a recipe site's tagging job get? Its developer has already reworked it twice. The job labels a large archive of recipes through the Claude API, it now runs independent requests side by side, and each request carries several recipes. Adding more workers has stopped helping.

Those two changes, concurrency for independent tasks and packing several items into one request where the task allows, are the ones suited to a job whose finish time matters. Once both are in place, rate limits become the bound on how soon the job can end.

The developer's next step is to look up the current Claude API rate limits and plan the job's schedule around them. Because packing alters what the model reads, the quality of each recipe's tags should also be confirmed on an eval.